CLI sign-in, Workload Identity Federation, App Attest and API keys are four ways to authenticate to Claude Platform, and the Authentication guide compares them. CLI sign-in uses Anthropic's `ant` command-line tool and opens a browser:

```bash
ant auth login
```

Afterward, the SDK and the CLI use those credentials automatically unless `ANTHROPIC_API_KEY` is set. Signing in this way is recommended for local development. Workload Identity Federation is the option to set up for code that runs in CI or on a server with an identity provider.